**Checking what an RBAC Role grants**

The question of which permissions a given RBAC Role grants has its own request in the Claude API. A caller takes the role's ID, places it in the roles path, appends `/permissions`, and sends the request with GET. That beta organization operation carries the name List RBAC Role Permissions.

```
GET /v1/organizations/rbac_roles/{rbac_role_id}/permissions
```